The environment for a Claude Tag channel session is the place the session runs, and it comes from configuration. Sessions run on the environment or runner pool set on the nearest scope, meaning a level such as the Slack channel or its workspace, or set by a matching channel rule. When none is set, they run on the organization's default environment. Slack Connect channels and channels with channel-only access don't use an environment set by a channel rule.